# Code review: a script that creates a Claude Enterprise RBAC Group

A teammate submitted this curl call to the Claude API's Create RBAC Group endpoint, which is available to Claude Enterprise organizations only. An RBAC Group is a role-based access control group. The pull request says that the script "creates the group with its role" and "is safe to rerun, because the name will clash."

```bash
curl https://api.anthropic.com/v1/organizations/rbac_groups \
    -H 'Content-Type: application/json' \
    -H "Authorization: Bearer $ANTHROPIC_API_KEY" \
    -d '{"name": "Engineering", "role_ids": ["rbac_role_016J8xVtKpDq3Wy9ZmN2hR4s"]}'
```

**Remove `role_ids` from the body.** The endpoint defines `name` as its sole body parameter. `role_ids` is a response field that reports the roles attached to the group, and it is read-only on this API. The role has to be attached in the admin settings.

**The rerun claim is wrong.** The API does not enforce unique group names, so a second run is not turned away because "Engineering" is taken. Save the `id` from the first response instead of counting on a name conflict.

**Validate the name if it becomes an input.** It must be a string between 1 and 255 characters long, which rules out an empty value.

**The missing version header is acceptable.** `anthropic-version` is an optional string header here. The corrected call includes it with the value `2026-10-21`:

```bash
curl https://api.anthropic.com/v1/organizations/rbac_groups \
    -H 'Content-Type: application/json' \
    -H 'anthropic-version: 2026-10-21' \
    -H "Authorization: Bearer $ANTHROPIC_API_KEY" \
    -d '{"name": "Engineering"}'
```